**The Anthropic API gives "unrestricted" for a workspace's allowed geos, so I assumed Terraform returns that as a plain string too. Is that right?**

No. In the Anthropic Terraform provider's `anthropic_beta_workspace` data source, `data_residency.allowed_inference_geos` is typed as a list of strings holding the permitted inference geo values. The API value "unrestricted", which means that all geos are allowed, therefore shows up as the one-element list `["unrestricted"]`. A comparison against a bare string will not match, so test for membership in the list:

```hcl
variable "workspace_id" {
  type = string
}

data "anthropic_beta_workspace" "this" {
  workspace_id = var.workspace_id
}

output "all_geos_allowed" {
  value = contains(
    data.anthropic_beta_workspace.this.data_residency.allowed_inference_geos,
    "unrestricted"
  )
}
```